Trimming a textbook photo down to just the wanted part is a step that can be skipped when preparing leveled lesson materials. A whole two-page spread, with its diagram and sidebar, works as the attachment, since the fine print and the labels on the diagram are still read reliably in the uncropped photo or scan. The model that provides this close reading in Claude Cowork is Claude Opus 5.5.